Some Canva Education (.edu) accounts can be connected from a Claude account outside an Enterprise even though Canva is a supported connector and the organization has its domain restriction on. The reason is that the service doesn't provide the identity details Claude needs to confirm the email domain in those cases. Wherever Claude can't perform the check, it lets the connection proceed normally instead of blocking it. This allow-when-unknown behavior is part of how the Claude Enterprise setting "Restrict verified-domain connectors to your enterprise" operates.